**Q: My understanding is that Anthropic's ISO credential is only about information security, and it has nothing specific to AI. Still true?**

No. Alongside ISO 27001:2022 for Information Security Management, Anthropic maintains ISO/IEC 42001:2023, and that credential covers AI Management Systems. It is one of the compliance credentials Anthropic lists for commercial products such as Claude for Work and the Anthropic API.

When you cite it, use the full designation, ISO/IEC 42001:2023. Copies of Anthropic's compliance documentation can be requested from its Trust Portal. Consumer products such as Claude Free, Pro and Max, and Claude Code used from accounts on those plans, are handled separately from this list.